**Q: So after I finish the intake for a new matter in regulatory-legal, I still have to say yes before it becomes my active matter?**

Yes. Once the intake interview is complete, the matter-workspace skill in claude-for-legal's regulatory-legal plugin has Claude write `matters/<slug>/matter.md` from a template, seed `history.md` with a single "Opened" entry and create an empty `notes.md`. The slug is the matter's short name. The skill then tells Claude not to switch to the new matter automatically. Claude is to ask "Want to switch to `<slug>` now?" and show the command that makes the change:

```
/regulatory-legal:matter-workspace switch <slug>
```